**My project still targets an older Claude Opus model on Google Cloud, and I'd honestly love not to update all the code by hand. Can any Anthropic tool do the move for me?**

Claude Code can migrate your code to a newer model. Enter this command in Claude Code:

```text
/claude-api migrate this project to the latest Claude Opus model
```

If your project runs on Claude Models on Google Cloud (Google managed), check the endpoint type too. Regional endpoints, which target one named region such as `"us-east5"`, serve only Claude Sonnet 4.6 and earlier models, so anything newer needs a global or multi-region endpoint. Claude Opus 5.6 also requires a project with data sharing turned on or zero data retention approved for that model, and requests return a 403 error otherwise.